A QA tester, Oluwaseun, has to write a checklist of every plain HTTP request that a sample chat backend answers, so that each one gets exercised at least once.

The Simple Chat App demo in anthropics/claude-agent-sdk-demos exposes five REST endpoints:

| Request | Purpose |
|---|---|
| `GET /api/chats` | List all chats |
| `POST /api/chats` | Create a new chat |
| `GET /api/chats/:id` | Get chat details |
| `DELETE /api/chats/:id` | Delete a chat |
| `GET /api/chats/:id/messages` | Get a chat's messages |

Two of them act on the collection at `/api/chats`, and three act on a single chat identified by `:id`. A natural test order is to create a chat, list chats, fetch its details and messages, then delete it. Sending a message is absent from this table because the demo's client does that over the WebSocket at `ws://localhost:3001/ws`.